Windsor.ai, a plugin in the Claude marketplace, lets Claude query many advertising, analytics and social platforms. Its listing names Instagram, Meta Ads (Facebook Ads), Google Ads, Google Analytics 4, Google Search Console, Google Business Profile, Facebook Pages, YouTube, TikTok, TikTok Ads, LinkedIn Ads, LinkedIn Pages, Google Merchant Center, Microsoft Ads (Bing), Amazon Ads, Pinterest and Snapchat. These are part of a larger set of 350+ data sources that the listing advertises.